**Fixing a typo while the host is still taking calls**

A flight school's developer edits `config/` for its Claude Enterprise MCP tunnel, recreates the Docker Compose containers, and finds no `mcp-proxy listening` line in the proxy's log. The instinct is to open the file and start hunting for the mistake.

One command comes first. Stop the tunnel client so that this host takes no requests:

```bash
docker compose stop tunnel-client
```

Now correct the error. Afterwards, repeat the entire command from the install's deployment directory, not just part of it:

```bash
docker compose stop tunnel-client &&
  docker compose up -d --force-recreate mcp-proxy tunnel-client &&
  sleep 5 && docker compose logs mcp-proxy
```

Once `mcp-proxy listening` appears, move on to `docker compose logs tunnel-client`, which should show `relay authenticated` and no `at capacity` line.